Inside a `v<N>` directory, `change.md` does two jobs for the claude-api skill's eval report on a Claude app. It gives the rationale, meaning what changed in that non-baseline variant and why, and its first line that is not a heading becomes the variant's one-line description. Omitting it leaves the report's Harness Changes panel with no rationale, so a reader can see that a metric moved but cannot see what caused the movement.